**Where design-space-explore sits in Claude for Manufacturing**

Claude for Manufacturing is a plugin of skills for plant work, published in the anthropics/claude-plugins-official repository as a reference implementation that is not actively maintained. One of its skills, `design-space-explore`, generates batches of CAD variants in Autodesk Fusion by changing parameters on a model an engineer already has. It does not run analysis on those variants.

The plugin groups some of its skills into named chains. `design-space-explore` belongs to none of them, yet it has a clear downstream partner: its output goes directly to `trade-study-report`. One skill produces a record and the other consumes it. The skill compares this arrangement to Chain 4, where `breakdown-diagnosis` stands in the same producer role toward `daily-production-report`.

The record passed between the two design skills is the variant manifest, with one row per variant holding its ID, parameter values, computed properties, status and document reference. Its format is fixed by a shared contract, `../../shared/contracts/variant-manifest.md`. The skill loads that contract when it emits its output, because the file sets out exactly the shape that `trade-study-report` reads.

Two metrics are attached to the skill. The first is configurations evaluated per program. The second is design cycle time. The skill frames its purpose against hand modeling, which it describes as evaluating three to five options and picking the best of that small set, whereas `design-space-explore` generates many variants at once in the CAD tool the engineer already has open.